**Q: Is Claude Code limited to the files in my repo, or can it reach Jira and the like?**

Claude Code can connect to systems beyond the repo. According to the page for Anthropic's "Claude Code: Foundations" webinar, it connects to your existing systems via MCP, and the page gives three examples: Jira, GitHub and internal databases. The webinar covers these MCP connections in its topic on scaling from one agent to a fleet, together with choosing the right model for the job and moving to parallel agent teams.